`/effort` is the command associated with the effort setting in Claude Code. It relates to the same setting found in Claude Chat and Claude Cowork, which controls how thoroughly Claude works through a task on its own before returning an answer. Claude Code also has settings that control the effort level.